**How far back the per-user token report reaches**

Per-user token usage for a Claude Enterprise organization can be requested from 2026-01-01T00:00:00Z onward, and no earlier. There is also a rolling lookback: for the first page of results, the range has to begin on a UTC day no more than 456 days before today's UTC day. Both bounds govern the inclusive start of the range, written as a timezone-aware RFC 3339 date-time. On the legacy Claude API endpoint `GET /v1/organizations/analytics/user_usage_report`, that start is the mandatory `starting_at` query parameter.